Hiroshi maintains a Discord bot that writes campaign recaps for tabletop groups. To wait for Claude's streamed recap, he built his own promise, attached listeners inside it, and resolved it from a callback. Each new failure case meant one more listener and one more `reject` branch to remember.

Wrapping a stream's `.on()` events in `new Promise()` is an anti-pattern in the Claude API's TypeScript SDK. The stream object already offers `finalMessage()`, which handles all completion, error and abort states internally and returns the complete `Anthropic.Message`. Hiroshi can delete the wrapper and await that method:

```typescript
async function writeRecap(notes: string) {
  const stream = client.messages.stream({
    model: "claude-opus-5-6",
    max_tokens: 64000,
    messages: [{ role: "user", content: `Recap this session: ${notes}` }],
  });
  return await stream.finalMessage();
}
```

Listeners such as `stream.on("text", ...)` still have a job, which is receiving text fragments for live display. Waiting for the end of the reply belongs to `finalMessage()`.